**Computer toolset tool use blocks in the Claude API (beta Messages)**

`BetaComputerDoubleClickToolUseBlock`, `BetaComputerHoldKeyToolUseBlock`, `BetaComputerKeyToolUseBlock` and `BetaComputerLeftClickDragToolUseBlock` are objects in the Claude API's beta Messages reference, each representing a call to one mouse or keyboard action. They have the same layout. `type` is `"tool_use"`, `id` is a string matching `^[a-zA-Z0-9_-]+$`, `input` depends on the action, `name` gives the action, `toolset_name` is `"computer"`, and `caller` is optional. A `key` block with a placeholder `id` looks like this:

```json
{
  "type": "tool_use",
  "id": "example_id_1",
  "name": "key",
  "toolset_name": "computer",
  "input": { "text": "ctrl+s" }
}
```